# `/usage` spend figures behind a Claude apps gateway

The `/usage` command in Claude Code gained spend figures for today, this week and this month in version 2.1.319 (November 6, 2026). The addition was for developers who work behind a Claude apps gateway and have no spend limit. The figures depend on the gateway's version too: it has to run 2.1.319 or later.